Nonprofits use a grant-finding service that should discover new funding calls online and then crunch each applicant's budget figures. Its developer has priced the prototype purely by multiplying tokens by the model's rate.

That estimate omits two items. Both jobs fit server tools on the Claude API, which Anthropic runs with no handler code in the application. The web search tool finds information beyond the knowledge cutoff, with cited sources, and is charged per search performed in addition to tokens. The code execution tool runs Python and Bash in a sandboxed container to analyze data, and it has usage-based rates of its own on top of tokens. Enabling search in the Python SDK looks like this:

```python
client = anthropic.Anthropic()
response = client.messages.create(
    model="claude-opus-5-6",
    max_tokens=4096,
    tools=[{"type": "web_search_20260209", "name": "web_search"}],
    messages=[{"role": "user", "content": "Find open arts education grants."}],
)
```

Each tool's usage and pricing page lists its rates.